A backend developer at a logistics company is reviewing a teammate's pull request. The new client for the Claude Compliance API has a function meant to enumerate groups, but the URL constant is a placeholder and the HTTP method is marked with a question mark. He needs to fill in both before approving it.

The operation is called List Compliance Groups. Its method is GET and its path is `/v1/compliance/groups`, so the two values become:

```python
LIST_GROUPS_METHOD = "GET"
LIST_GROUPS_PATH = "/v1/compliance/groups"
```

The path has three segments: the version `v1`, then `compliance`, then the plural `groups`. Nothing follows the last segment, and no part of it is a variable to be substituted. Adding an identifier after `groups` would turn the request into a different Compliance API operation, Get Compliance Group.